**Q: Two hook questions for Claude Code. How do I know where a hook asking for confirmation came from? And why did my async hooks go silent?**

Both trace back to Claude Code 2.1.75, released March 13, 2026.

For the first: that version added a hook source display to permission prompts. When a hook requires confirmation, the prompt shows whether the hook came from settings, a plugin, or a skill.

For the second: the same release suppressed async hook completion messages by default, so seeing no message doesn't by itself mean that the hook failed to finish. The messages remain visible in transcript mode, or when you start Claude Code with the `--verbose` flag:

```
claude --verbose
```